**Two ways to hand audit documents to Claude**

Someone whose audit documents live together in one folder can give Claude access to that folder. Someone who wants to supply files one by one can add individual files with the + button. Both routes are available in the Claude desktop app, so the first steps are to download Claude Desktop and start a new task. From there, Claude Cowork has the material it needs to prepare the documents for the audit.